The target-tier support check is a required part of stepping down to a cheaper Claude model. Confirm which parameters and effort levels the target tier supports, including the `thinking` configuration the current code sends, which the target may reject. Reset effort to that tier's default and avoid a hardcoded level, because both the default and the supported range vary by model. A tier without `effort` support is evaluated at its single default only.